**Why a plugin installed in Code doesn't load in chats**

A plugin that works in Code sessions but nowhere else in Claude Desktop on third-party (3P) may have been installed in **Code** from a marketplace that the user added. Plugins installed that way are limited to Code sessions. The app has two parts for this purpose, **Code** and everything else, and a user-added marketplace belongs only to the part in which it was added.